**I paused a Claude Managed Agents deployment from Python, but there's no `resume`. I also expected `deployments.runs`. What are the real names?**

The opposite of `pause` is `unpause`. The deployment methods in the Python and TypeScript SDKs are:

```
client.beta.deployments.create
client.beta.deployments.update
client.beta.deployments.pause
client.beta.deployments.unpause
client.beta.deployments.archive
client.beta.deployments.run
```

Runs aren't nested under `deployments`. They form a separate resource, `client.beta.deployment_runs` (written `deploymentRuns` in TypeScript), with `list` and `retrieve`. Keep the singular method apart from that resource: `deployments.run` is an action on a deployment, and `deployment_runs` is where you look runs up. Both are part of the Managed Agents beta, and the SDK adds the `managed-agents-2026-04-01` header.